**Deciding where an MCP server loads and who gets it**

Two questions come up whenever you add a Model Context Protocol (MCP) server to Claude Code. Should it load in one project or in all of your projects? Should teammates receive the same configuration? Both answers follow from the installation scope you pick, which is one of local, project or user. When an administrator wants to supply a server to every user, the route is managed configuration, which can deploy or provide servers for everyone.